**Compartment ID goes in the policy before the key is attached**

A workspace's compartment ID, the value that identifies it in an AWS KMS key policy, has to be added to the policy ahead of attaching the key to that workspace. This ordering applies on Claude Platform when a customer-managed encryption key (CMEK) is limited to specific workspaces. For a workspace that doesn't exist yet, the consequence is that it is created without the key at first.